Hannah leads a mobile team and checks changes with Claude Code all day. A one-line copy edit deserves a light pass, while a payment rewrite deserves a hard look with repairs applied. She has been typing these wishes as long paragraphs of instructions.

Arguments to `/review` cover this. The command is an alias of `/code-review` and accepts the same effort levels and flags. The effort levels are `low`, `medium`, `high`, `xhigh`, `max`, and `ultra`. The flags are `--fix`, `--comment`, `--include-nits`, `--include-pre-existing`, and `--max-findings`, which takes a number, `all`, or `default`. An optional PR number, branch, or path goes last.

```
/review low
/review high --fix
/review xhigh --include-nits --max-findings all 1234
```

The first line suits the copy edit. The second suits the rewrite, because `--fix` applies the findings. The third reviews pull request 1234.